Customers of a recipe app keep reporting instructions that stop mid-sentence, somewhere around step six. Kenji, the on-call engineer, wrote a script that flags replies without a final period, and it misfires on lists.

A more reliable signal is already in his traces. The Anthropic Python SDK emits an OpenTelemetry span, a timed record with attributes, for each Messages API request, and the span's `anthropic.message.stop_reason` attribute says why the response ended. An answer that finished shows `end_turn`, while `max_tokens` marks a truncated answer. Kenji should create an alert in his observability backend on spans where `anthropic.message.stop_reason` equals `max_tokens`. The same span carries `gen_ai.request.max_tokens`, so he can see the limit that the call requested. None of this needs prompt or response text, so it works in the default `metadata_only` mode. SDK tracing is in beta, so attribute names can change between versions.